# Self-test: four Claude Sonnet 5.6 migration cases

**Case 1.** A script still calls Claude Sonnet 3.7 through the Messages API. Which migration steps fit?

*Answer:* Those for Claude Sonnet 4 (`claude-sonnet-4-20250514`), which also cover the Sonnet models that came before it. Had the workload been an agent on Claude Managed Agents, the Messages API steps wouldn't be the right ones, because agents have separate steps for moving to a new model.

**Case 2.** An extraction job on Claude Haiku 5.5 sets its tool choice to `tool`, so that one particular tool is always called. What happens on Claude Sonnet 5.6?

*Answer:* This is forced tool use, and Claude Sonnet 5.6 returns an error for it. Tool choice has to be `auto` or `none`; `any` and `tool` need an alternative. The same break reaches code from Claude Sonnet 5, 4.6, 4.5 and 4 and from Claude Haiku 4.5.

**Case 3.** A Claude Sonnet 4.6 service sets a thinking budget and `top_p`. A Claude Sonnet 4.5 service does the same and also ends `messages` with a prefilled assistant turn. What must each drop?

*Answer:* Both drop the budget and the sampling parameter, since Claude Sonnet 5.6 returns errors for them. The second also drops the prefill. Prefill errors are a change for code from Claude Sonnet 4.5, Claude Sonnet 4 and Claude Haiku 4.5.

**Case 4.** An Amazon Bedrock application calls `bedrock-mantle`, counts tokens before sending, and finds no Claude Sonnet 5.6 among that endpoint's supported models. What comes first?

*Answer:* Checking feature support, token counting included. After that it can move to `bedrock-runtime` (the `InvokeModel` and `Converse` APIs), the endpoint that the ID `global.anthropic.claude-sonnet-5-6` is meant for.